**Need an inventory of all groups in Claude Enterprise. Endpoint, scope, fields?**

Send `GET /v1/organizations/rbac_groups` on the Admin API, using an Enterprise Admin API key that carries `read:rbac_groups`. You get the groups your enterprise created directly and those managed by your identity provider through SCIM in one list; `source_type` tells them apart.

The response wraps the groups in `data`, next to `has_more` and `next_page`. Each `rbac_group` object has `id`, `name`, `source_type`, `role_ids`, `created_at` and `updated_at`:

```json
{
  "data": [
    {
      "type": "rbac_group",
      "id": "rbac_group_01UvWxYzAbCdEfGhIjKlMn",
      "name": "Engineering",
      "source_type": "direct",
      "role_ids": ["rbac_role_01CdEfGhIjKlMnOpQrStUv"],
      "created_at": "2026-03-18T10:01:42Z",
      "updated_at": "2026-05-02T08:55:09Z"
    }
  ],
  "has_more": false,
  "next_page": null
}
```

The group endpoints exist only for Claude Enterprise organizations, not for Claude Console ones.